**If Claude Code runs inside a repository on someone's laptop, does the Compliance API end up with a record of everything in that folder?**

It doesn't. A session on a user's machine is called a local session, and Anthropic's Compliance API excludes any on-device activity in a local session that is never sent to Anthropic. Local files that Claude did not read are the typical case. If a folder holds two hundred files and Claude reads three of them, the other 197 are not available through the API.

What a local session transcript carries is user prompts, assistant responses, and tool activity. It is not a complete log of what happened on the device.